The label `anthropic.com/role=server` finds the server Deployment of self-hosted Claude Managed Agents on Kubernetes when you stop an old release:

```bash
server=$(kubectl -n cma-server get deployment -l anthropic.com/role=server -o jsonpath='{.items[*].metadata.name}')
echo "$server"
```

Empty output is a reason to check that `kubectl` points to the right cluster. The same label selects the pods to wait for when you stop the servers, which you do after the dispatcher (the sandbox manager) and the sandboxes are stopped:

```bash
kubectl -n cma-server scale deployment/$server --replicas=0
kubectl -n cma-server wait --for=delete pod -l anthropic.com/role=server --timeout=90s
```